The `ide` MCP server, which the Claude Code VS Code extension runs so that the Claude Code CLI can connect to the editor, binds to `127.0.0.1`. Its port is random, falls in the range 10000–65535, and is not configurable. The transport is unencrypted `ws://`. TLS would not add protection, because the socket is loopback-only and any process able to capture the traffic can also read the auth token from the server's lock file.